# Timeline: protecting a Google Cloud project before and after you accept the ZDR terms

On Claude Models on Google Cloud (Google managed), your options for keeping zero data retention (ZDR) off a project depend on whether your company has accepted the Platform Zero Data Retention terms yet. The requests to protect are those that shouldn't get ZDR, such as ineligible end customers calling models that the terms cover.

**Before acceptance: two routes are open.**

1. *Keep an already linked project.* Ask your Anthropic account team to hold ZDR off it. The entire project must then satisfy the 30-day data retention requirement of its models. Hold off on accepting until the team has confirmed.
2. *Start a new project.* Configure it to meet the 30-day retention requirement of the models it uses, ask the account team to keep ZDR off it, and leave it unlinked in the Verification Portal until they confirm.

**After acceptance: use the new-project route.** ZDR can now cover every project linked to your company. That includes projects linked later, whether you or Anthropic does the linking, so a fresh project still has to stay unlinked until the account team answers. ZDR might also extend to models outside your terms, and the project's own data retention setting in Google Cloud might not block it.

**Once ZDR has reached a project.** You have no way to reverse it, and the account team might be unable to as well.

**Before eligible traffic moves.** On this platform the Anthropic account team confirms that access is on, as it does for Amazon Bedrock and Microsoft Foundry. Checking retention settings yourself and sending a test request is the procedure for the Claude API, Claude Platform on AWS, and Claude Models on Google Cloud (Anthropic managed).